**Q: We're adding the computer use toolset to a Claude API app that uses prompt caching. Does the cache marker go on an individual member such as `screenshot`, or somewhere else?**

It goes on the toolset entry itself. `cache_control` sets a prompt-cache breakpoint at a tool definition and is available on all tools. For `computer_toolset_20260801` and `browser_toolset_20260801`, it belongs at the top level of the entry, never inside the member settings in `configs`, where each value accepts only `enabled` and `defer_loading`.

```json
{
  "type": "computer_toolset_20260801",
  "cache_control": { "type": "ephemeral" }
}
```

One restriction applies: a tool with `defer_loading: true` can't also carry `cache_control`. If your toolset's members are deferred, leave the marker off that entry and set the breakpoint on a non-deferred tool.